To give Claude a first piece of multi-step work in Cowork mode, a new user installs the desktop app, points Claude at a working folder, connects their tools, and delegates the work end-to-end. These four parts of a first task come from Anthropic's Cowork team, which teaches them in a one-hour, on-demand webinar named "Cowork Workshop: Foundations".